`BetaManagedAgentsRefreshHTTPResponse` is the object type for a captured HTTP response in the result of the Claude API's beta `mcp_oauth_validate` endpoint, which validates a vault's MCP OAuth credential. It has four fields: `status_code` (the HTTP status code, an int32 number), `content_type` (the value of the `Content-Type` response header), `body` (the response body as a string) and `body_truncated` (a boolean). Sensitive values in `body` are scrubbed, and the text may be truncated, which `body_truncated` indicates.